**Q: I assumed that adding an agent to a coordinator's roster in Claude Managed Agents makes it adopt the coordinator's prompt and tools. Should I strip those from the worker?**

Keep them. A roster entry such as `worker.id` in `predefined_agents` is only a reference to another agent. When the coordinator delegates to it, the worker runs on its own `model`, its own `system` prompt and its own `tools`, exactly as you defined them when creating that agent.

Billing follows the same rule: the worker's tokens are charged at its own model's rates rather than the coordinator's. A worker on `claude-haiku-5-5` under a coordinator on `claude-opus-5-6` is billed as Claude Haiku 5.5. What you're describing is the `{"type": "self"}` entry, whose copies share the coordinator's model, system prompt and tools. Managed Agents is in beta.